**When a host that Claude Code sessions call needs a sign-in**

Some hosts that sessions in a Claude Code self-hosted environment call require a sign-in. In a finished proxy setup, Claude Tag bundles allow the hosts those sessions need and include a credential where a host asks for one. Questions about a secrets file, a cloud secret manager, secret references, or the AWS and Google Cloud identities that belong to the proxy itself all fall under credentials for the self-hosted Agent Proxy, which is in public beta.